Anthropic's affiliates, licensors, distributors, and service providers are all covered by one shared term in Anthropic's Consumer Terms of Service. A company that distributes for Anthropic, for example, falls under it, as does one that licenses to Anthropic. The definition was updated to include these four groups effective April 15, 2024, and the term is "Providers".